A game studio's test lead ran an agent through very long visual checks, with a fresh screenshot at nearly every step. The pictures alone were enough to fill the context, and she cared about speed as much as cost.

This is the case where pruning wins, says the README of the computer-use-best-practices quickstart in Anthropic's claude-quickstarts repository. When images by themselves would push the conversation over the summarization trigger, the token count at which the server condenses the history, one inexpensive rollover every `cfg.image_prune_interval` images is much cheaper than letting summarization happen. A rollover is the point where the kept screenshots drop back to their minimum count.

Latency diverges most here too. The summarization sub-call has to generate output tokens, and those are slow to produce. A rollover is therefore dramatically faster than a summarization, even when the two cost about the same in dollars.